**Own cost versus list price in Linked billing cost data**

A request billed to a linked customer costs the app's organization nothing, yet it still has a list price. The Usage and Cost Analytics API's cost endpoint keeps those two figures apart for Linked billing (Claude Platform OAuth, beta). The organization's own cost, measured like the Claude Console's **Your spend** and equal to 0 on customer-paid requests, is in `amount`. The list price, reported for organization-paid and customer-paid requests alike, is in `list_amount`.